An aquarium-care assistant sends the same long species reference with every question, and most of those tokens are billed as prompt cache reads. Its developer moves the assistant from Claude Haiku 5.5 to Claude Opus 5.6 and keeps the old discount percentage in the forecast, which now overstates the cost of cache reads.

The price of a cache read is a share of the base input price, and the share depends on the model:

* 2.5% on Claude Fable 5.2 and Claude Fable 5.1
* 5% on Claude Opus 5.6, Claude Opus 5.5, Claude Sonnet 5.6 and Claude Sonnet 5.5
* the standard 10% on Claude Haiku 5.5

For Claude Opus 5.6, 5% of the $4 base input price is $0.20 per million tokens, half of what a 10% assumption predicts. The forecast needs one rate per model rather than a single constant.